**Acceleration phase: recommended actions**

Acceleration is Phase 3 of a Claude for nonprofits rollout and centers on scaling and integration. Admins build a weekly use case spotlight schedule. They track activity metrics in the usage analytics dashboard and with surveys. In admin settings, they enable the appropriate connectors and capabilities, with the MCP connector directory listed as a key resource. Success stories are shared internally on a regular basis.